**Q: Sometimes the agent shouldn't act alone and a person needs to look at a reorder. I'm new to StockPilot. Is there a standard message for that?**

There is. The notify-templates skill in the StockPilot workshop (anthropics/cwc-workshops) has an escalation template for cases where human review is needed:

```
:octagonal_sign: *Review needed* — {{sku}}
Recommended qty: {{qty}} (confidence {{confidence}})
Flags: {{flags_csv}}
Reason: {{reason}}
```

Its first line shows the `:octagonal_sign:` emoji code, the words "Review needed" and the SKU, the stock code of the item in question. The second line gives the recommended quantity along with a confidence value. After that come the flags, as a comma-separated list in `{{flags_csv}}`, and finally the reason the case needs review.